**Q: I already know which feature I want measured. Can I skip the opening question of the eval interview in the `claude-api` skill?**

You can answer it up front. The first thing `/claude-api build-eval` wants to learn is what you want to measure, and any argument you pass to the command is treated as your answer to that question:

```
/claude-api build-eval the invoice data extraction step
```

Here the interview takes "the invoice data extraction step" as the thing to evaluate and confirms it with you, where it would otherwise ask from scratch. The argument covers only that first question. The rest of the interview still happens, including the two sign-offs in which you approve the eval's inputs and its grading method.